**Connect a gateway: reconnecting after removal in Claude Tag**

**Connect a gateway**, the button in the **Gateways** section of Claude Tag's Federated agent access, also brings back a gateway that was removed. Click it and enter the same address as before. Registering that address restores the existing connection, which stayed in its bundle after the removal. In the bundle step that follows, you are offered only the bundles that the gateway isn't already in.